Someone who uses Claude Free, Pro or Max, or who runs Claude Code from an account on one of those plans, is using a consumer product. That use sits outside the list of products covered by zero data retention (ZDR), Anthropic's arrangement for not storing inputs or outputs beyond what law or combating misuse or harm requires. ZDR belongs to the commercial side: it concerns certain products such as the Anthropic Messages API and Claude Code on Enterprise plans, and it depends on Anthropic's approval.